**How many dead model IDs point to `claude-opus-4-8`?**

*I'm writing a lint rule that flags retired Claude model strings and suggests a fix. Which ones should suggest Opus 4.8?*

Five retired IDs have `claude-opus-4-8` as Anthropic's recommended replacement:

| Retired ID | Retired on |
| --- | --- |
| `claude-opus-4-1-20250805` | August 5, 2026 |
| `claude-opus-4-20250514` | June 15, 2026 |
| `claude-3-opus-20240229` | January 5, 2026 |
| `claude-2.0` | July 21, 2025 |
| `claude-2.1` | July 21, 2025 |

Retired means that the model is unavailable and requests to it fail. These dates cover Anthropic-operated platforms such as the Claude API, while partner-operated ones such as Amazon Bedrock set their own schedules. Keep Claude Opus 4.5 out of this rule, because its named replacements are `claude-opus-5-6` or `claude-opus-5-5`.